`drain()` is the coroutine that a Python webhook handler launches in the background for a Claude Managed Agents self-hosted sandbox. It iterates over the work poller, which claims queued items, and awaits `handle_item` for each one in the `/workspace` working directory. The work ID comes from `work.id`, the session ID from `work.data.id`, and the per-session secret from `work.secret`.

```python
async def drain() -> None:
    async for work in client.beta.environments.work.poller(
        environment_id=environment_id,
        environment_key=environment_key,
        block_ms=None,
        reclaim_older_than_ms=2000,
        drain=True,
        auto_stop=False,
    ):
        await client.beta.environments.work.worker(workdir="/workspace").handle_item(
            work_id=work.id,
            environment_id=environment_id,
            session_id=work.data.id,
            environment_key=environment_key,
            work_secret=work.secret,
        )
```